The retained-data lifecycle rules in the Enterprise Frontier Safeguards (EFS) Terraform setup file for Amazon S3 expire noncurrent versions only, after 3 days, under `slab/`, `media/`, `safeguards-data/slab/` and `safeguards-data/media/`. One example:

```hcl
rule {
  id     = "anthropic-slab-noncurrent-expiry"
  status = "Enabled"
  filter {
    prefix = "slab/"
  }
  noncurrent_version_expiration {
    noncurrent_days = 3
  }
}
```

Reports under `inventory/` and `safeguards-data/inventory/` expire at 14 days, and their noncurrent versions after 3. Two rules cover the whole bucket: `anthropic-abort-incomplete-multipart` aborts unfinished multipart uploads 7 days after initiation, and `anthropic-expire-delete-markers` removes expired delete markers.